A new hire on a business development team inherits a set of accounts from a colleague who moved to another office. She wants to know who was emailed, which meetings took place, and how well her firm knows each contact. Her question is whether she can get at that history while talking with Claude.

The Affinity listing in the Claude marketplace says she can, where her firm has recorded that history in Affinity. In its words: "Every email captured, every meeting logged, every relationship scored by your firm is now available directly in the conversation." The claim covers three kinds of data: captured emails, logged meetings and scored relationships. Among the plugin's listed tools, `get_meetings` and `get_relationship_strengths` carry names that match the last two.